**We're rolling our Zoom integration out to a much bigger account next month. A colleague says our list-fetching code shouldn't trust that it got everything back. Is she right?**

She is. The Zoom plugin in Anthropic's knowledge-work-plugins GitHub repository has a REST API troubleshooting guide, `common-issues.md`, and its pagination advice reads: "For large accounts, always code defensively for partial results."

A partial result is a response that holds only some of the records you asked for. Coding defensively means that your code allows for that case instead of treating what it received as the complete list. The guide attaches this warning specifically to large accounts, which matches your rollout. It also notes that Zoom endpoints page in two ways, through `next_page_token` or through `page_number` with `page_size`.